# Questions and answers: how a Managed Agents workflow run ends

In the Claude Managed Agents beta API, the session's agent can start a workflow run, which is background work that follows a plan the agent wrote as a program.

**How do I know a run is over?**
The run emits `workflow_run.status_ended`. It does so exactly once, and no other `workflow_run.*` event for that run follows it.

**What outcomes can it report?**
The `result.type` field has three values. `completed` means the plan finished, `stopped` means the agent stopped the run, and `error` means the run failed or reached its time limit. In the last case `result.error` explains why.

**Can I treat `completed` as success?**
No. It reports only that the agent's program finished, and it makes no statement about whether the work turned out correctly.

**Does a timeout have its own result type?**
It does not. A run that reaches its time limit ends with `result.type` of `error` and an error `type` of `timeout_error`. The accompanying `message` is brief, comes from the server, and never holds content from the run or its agents.

**Which other error types can end a run?**
A `program_error` indicates that the plan failed or that the server refused it. A `thread_limit_error` indicates that the run exceeded the cap on threads a run can create. An `unknown_error` covers a failure without a type of its own. Each has a `message` as well.

**Will `result.error` ever be `max_workflow_runs_error`?**
No, only the `workflow_run.error` event carries that type. It means no run was created, because the session had reached its limit of open runs, the ones that have not ended.